In the partner-built Zoom plugin for Claude, the `virtual-agent/android` skill, which covers Zoom Virtual Agent in an Android WebView, is marked `user-invocable: false`. Its front matter sets that flag and then lists five trigger phrases:

```yaml
user-invocable: false
triggers:
  - "virtual agent android"
  - "android webview zva"
  - "zoomCampaignSdk:ready android"
  - "support_handoff android"
  - "javascriptinterface"
```